**`max_list_cost.amount`**

`max_list_cost.amount` is the field that sets the size of a budget, the spending cap on a session, in Claude Managed Agents (beta). Its value is a whole number of US cents written as a string. The value `"125"` means $1.25 USD, and `"500"` means $5. The field is named `maxListCost.amount` in the Java and PHP SDKs and `MaxListCost.Amount` in the C# and Go SDKs.